While sketching a data class for the pages Claude finds online, the developer of a beekeeping advice app guessed at fields named `link`, `date` and `body`. All three came back empty when parsing real responses.

Each item that Claude's web search tool returns on the Messages API has the type `web_search_result` and four further fields. `url` and `title` identify the source page. `page_age` tells when the site was last updated. `encrypted_content` is encrypted content that must be passed back in multi-turn conversations. One item looks like this, with the encrypted value shortened:

```json
{
  "type": "web_search_result",
  "url": "https://en.wikipedia.org/wiki/Claude_Shannon",
  "title": "Claude Shannon - Wikipedia",
  "encrypted_content": "EqgfCioIARgBIiQ3YTAwMjY1Mi1mZjM5...",
  "page_age": "April 30, 2025"
}
```

The first three fields suit a source list on screen. The app stores `encrypted_content` unaltered, because a later request fails with a 400 validation error when it is missing or changed.